**Where to look when a `-p` call is denied over a plugin's answer**

Someone running Claude Code as a plain `-p` run may see a tool call denied or asked about, with that call's own message, yet find no transcript line saying that their plugin's answer was overruled. The explanation is in the debug log, which is the only place such a run records it. That line is the held-verdict notice from sec-default, the mod that stops a person's installed plugins from loosening permission verdicts on `tool.check`.